Under each suggestion, a wine-pairing app has a "why this bottle" drawer filled with a condensed version of the model's reasoning. On Claude Sonnet 4 the developer never asked for that text specifically. After the move to Claude Sonnet 5.6, the drawer opens empty.

The drawer depended on a default. The thinking `display` value `"summarized"` is the default on Claude Sonnet 4.6, Sonnet 4.5, Sonnet 4 and Haiku 4.5. On Claude Sonnet 5.6 the default `thinking` block has a signature and no text, so migrated code has to request `"summarized"` explicitly. It returns summaries of the reasoning together with the progress updates written between tool calls. In the Python SDK:

```python
client.messages.create(
    model="claude-sonnet-5-6",
    max_tokens=16000,
    thinking={"type": "adaptive", "display": "summarized"},
    messages=[{"role": "user", "content": "..."}],
)
```